**What are the stages of a clinical-note-extract run, and do they change between one note and several?**

The architecture of clinical-note-extract, a skill in Anthropic's experimental Claude for Healthcare plugin, is described as one path for any number of notes:

```
schema  →  extract-batch.js  →  records[]  →  validation pass  →  report
```

The schema, which lists the variables to extract, goes to `workflows/extract-batch.js`. That workflow runs one worker per note. Workers have no tools, and their output is schema-enforced. The resulting records then go through a validation pass, made up of a span check and a per-system code lookup, and the run ends with a report. The skill's `SKILL.md` file is the orchestrator, and it sequences four steps: define, extract, validate and report.